Teams leaving Claude Enterprise for a third-party provider give up voice mode, Claude Tag, and Claude Security. Once the organization's cutoff date (the final day of claude.ai access) passes, they also lose claude.ai and the Claude mobile apps. They keep Claude in Chrome only if the organization uses the Enterprise Admin Console. Most daily work continues, with Code, Cowork, Chat, projects, memory, artifacts, scheduled tasks, skills, plugins, connectors, and file upload all present. The product offering this feature set is Claude Desktop on 3P.